# Questions about starting, resuming and stopping sessions in Claude Code 2.1.339

**What happens if a conversation would continue under another login?**
The terminal shows a prompt before the conversation continues on an account or organization other than the one it started on. The choices are to exit, change login or continue in a copy.

**Can the "This session belongs to another account" dialog be silenced?**
Yes. Version 2.1.339 gave it a "don't ask again" choice, and `CLAUDE_CODE_DISABLE_ACCOUNT_DIALOG=1` turns it off.

**What if I resume a Code Mode session where Code Mode is off?**
It is usually no longer refused. The session usually moves to the ordinary tools instead, and that move is for good.

**What did Code Mode gain?**
Remote Control, `/background` and `/fork` were all added to it.

**Does Remote Control switch itself on?**
It now asks in the terminal before it turns on by default. An admin can still enable it with `remoteControlAtStartup`, set in MDM (device management) or in `managed-settings.json`.

**Remote Control is off after the update. How do I restore it?**
The release changed how `disableRemoteControl` is read. Look through your settings files and remove this entry:

```
disableRemoteControl: true
```

**Why was a fix from 2.1.337 taken out?**
Version 2.1.337 had a fix for repeated refused requests in cloud sessions that were at a usage limit. It could make Claude start again after the user pressed Stop, so 2.1.339 reverted it.